An organization whose policy requires a person to approve each command has to change a Claude Code default. Out of the box, Bash commands that run inside the sandbox go ahead with no prompt, except in the cases documented for auto-allow mode, which leaves the sandbox as the control over them. The Claude Code HIPAA settings example README points to one key for this: change `sandbox.autoAllowBashIfSandboxed` from its default of `true` to `false`.